**Engineer's logbook: moving our EFS project to fresh storage**

Platform: Claude Models on Google Cloud (Google managed). Feature: Enterprise Frontier Safeguards (EFS), in beta, which keeps our end customers' retained prompts and responses in our Cloud Storage bucket.

**Entry 1.** The network team runs VPC Service Controls. That, like domain-restricted sharing, can block EFS setup, which is why we spoke to the Anthropic account team before the original setup. I confirmed that the perimeter still allows the EFS service accounts, comparing it with `cms-setup/accounts.tf` in the Terraform module and with the project-linking and key-access commands.

**Entry 2.** Two Safety Cases, the reports of possible misuse from automated review, are open in the current bucket. Responses are filed. The replacement waits until they close.

**Entry 3.** Both cases are closed. I added a second module block and a second output to `main.tf`, each under a new name, and ran the Terraform commands again.

**Entry 4.** Notifications for the new bucket are set up. After that I signed in as an admin and saved the new bucket.

**Entry 5.** The key is next. I created another key and saved it the same way as the bucket.

**Entry 6.** A teammate tried a quick request with no user profile and it was refused. On the models EFS covers, this project refuses anything lacking an active profile. Our own traffic and end customers without EFS use other projects.

**Entry 7.** I removed the old bucket and old key from the cleanup list. Each must keep working until it expires, since Anthropic still needs them for the data already stored.